`File.ReadAllBytes` and `Convert.ToBase64String` together prepare a local image for the Claude API C# SDK. The first loads the file's bytes from disk, and the second encodes them as a base64 string. That string is set as `Data` on a `Base64ImageSource`, along with the `MediaType` of the image, and the source goes on an `ImageBlockParam`.

```csharp
string imageData = Convert.ToBase64String(File.ReadAllBytes("chart.png"));

var image = new ImageBlockParam
{
    Source = new Base64ImageSource { Data = imageData, MediaType = MediaType.ImagePng },
};
```